**Q: Claude Science has life sciences plugins that cover clinical research, so I figured I could use it to help diagnose patients from their lab results. Fine to do?**

No. Claude Science is a research tool and isn't intended for clinical or diagnostic use. The **Claude Science: Life sciences** plugins do cover multidisciplinary fields in biology, chemistry, and clinical research, but research coverage doesn't make Claude Science a tool for diagnosing patients or for clinical use. It's built for work such as analyzing data, reviewing the literature, proposing hypotheses, designing experiments, making figures, and drafting manuscripts. Even for that research work, Claude can make mistakes, so check results before relying on them in research, publication, or decisions.